`evaluation/results.json` is the output file of the evaluation in the content moderation cookbook, "Content policy enforcement with Claude", in the anthropics/claude-cookbooks GitHub repository. The script `evaluation/run_eval.py` writes to it. That script runs the full moderation pipeline over the labeled samples of all three domains and compares each decision to its expected label.

```bash
# from capabilities/content_moderation/ (needs ANTHROPIC_API_KEY):
python evaluation/run_eval.py
```